Whether a TRES Finance platform change applies to a single wallet or to the whole chain or exchange depends on one optional argument, `internalAccountId`: supplying it scopes the write to that wallet, and leaving it out applies the write across the platform. The target itself must always be named through the required `platform` argument, for example `platform: ARBITRUM`. Values not mentioned in the call are kept, because only the submitted fields get merged. The mutation is `setPlatformSettings` in the TRES MCP GraphQL API, and `introspect("setPlatformSettings")` shows every argument it accepts.